**Preclinical study analysis in Claude: an overview**

A preclinical study tests a candidate therapeutic in models such as mice, and its records tend to be spread over many electronic lab notebook entries. Comparing two such studies by hand means opening each entry, copying out designs and results, and checking them against one another. Claude, Anthropic's assistant, offers another route: it connects directly to research platforms like Benchling, and the researcher puts questions to it in ordinary language, much as they would ask a colleague who knows the data.

The work that Claude takes over has three parts. It first retrieves data from several notebook entries and other sources held on the connected platform. It then synthesizes that material into comparisons that span experiments. Finally, it writes the result up as a polished report. Together these steps replace compilation that would otherwise cost hours of tedious manual effort.

All of this depends on one prerequisite. Claude must be connected to the research data management system where the lab keeps its records. Benchling is the leading example, although other platforms can fill the same role. The connection is what gives Claude the experimental data to work from.

With Benchling, retrieval and synthesis are divided between the two products. When a researcher asks how two stored studies compare, Claude reaches out to Benchling's agents, which are the means by which it obtains the study data. Claude then builds a comprehensive summary from what comes back and highlights the key differences. A request about two studies of the same formulation, for instance, can yield a summary showing that they shared a test article and analytical methods while using different animal models and dose ranges.